An architecture firm's building-plan review agent reasons about a drawing set across a long session, and the developer wants the reasoning from previous turns carried forward. The self-hosted Claude Managed Agents server reaches models through a company gateway, with `inference.provider` set to `gateway` and the format `anthropic-messages`.

With that format, keeping a model's earlier thinking takes two steps, and the order matters. First, verify that the gateway passes along both the `anthropic-beta` header and the `thinking.block_binding` request field. Turns can fail if it drops them. Once forwarding is confirmed, switch on `inference.thinking_binding` in the server's settings file:

```yaml
inference:
  provider: gateway
  thinking_binding: true
  gateway:
    url: "https://llm-gateway.example.com/v1/messages"
    format: anthropic-messages
    model_map:
      claude-opus-5-6: "corp-claude-opus"
```

Restart the servers after the edit.